`global.anthropic.claude-sonnet-4-6` is the model ID for Claude Sonnet 4.6 on Amazon Bedrock. Bedrock serves the model on the `bedrock-runtime` endpoint, which covers the InvokeModel and Converse APIs. This ID follows the Bedrock style and takes the place of the plain `claude-sonnet-4-6` ID that the Claude API uses for the same model.